It is late on release day, and Ingrid, a contractor on a mobile app, learns that her client's organization setup rules out the deep cloud review she had planned to run. She still wants her changes checked before she merges.

Ultrareview, the Claude Code research preview launched with `/code-review ultra`, depends on several conditions, including a claude.ai sign-in, a supported provider and compatible organization settings. When it can't be run, the fallback in Claude Code is the same command without the `ultra` argument:

```text
/code-review
```

This reviews the changes locally instead of in a cloud sandbox. Ingrid does give something up: ultrareview uses a larger fleet of reviewer agents and independently reproduces and verifies each finding, and it surfaces issues that a local review can miss. The local `/code-review` still gets her changes reviewed tonight.